**Q: Reviewing a setup script for Claude API federation on Azure. What does this step accomplish, and can I drop the last flag?**

```bash
az ad app update --id "$APP_ID" \
  --identifier-uris "api://$APP_ID" \
  --set api.requestedAccessTokenVersion=2
```

It does two things to the Microsoft Entra app registration that represents the Claude API audience. The `--identifier-uris` flag gives it the identifier URI `api://<APP_ID>`, and setting `api.requestedAccessTokenVersion=2` makes Entra issue v2.0 access tokens for it.

Keep the last flag. Anthropic's Entra federation setup assumes v2.0 tokens, and v1.0 tokens have different claim names and values, which affects what your federation rule must match. An existing registration that you reuse may emit v1.0 tokens, so decode a sample token and check its `ver` claim.